**I'm moving our existing Owners onto a custom role with Owner access. Does the order of steps matter? We also sync roles from our identity provider.**

Order does matter. Owner access (beta), the Claude Enterprise permission that gives a custom role all of an Owner's admin permissions, applies only to users who are set to "Custom" and who belong to a group assigned to that role. Switching an Owner's role to "Custom" removes their built-in Owner access, so add each person to the group first and change their role afterward.

If your roles come from directory sync with group mappings, map the user's identity provider group to "Custom" rather than Owner. Also note that Owner access matches the Owner role, not the Primary Owner role.